**New to this. My invite response has `rbac_group_ids: []`. Did something go wrong?**

An empty array just means that no RBAC groups are recorded on the invite. The `BetaOrganizationInvite` object returned by the Claude API's Create Invite endpoint (`POST /v1/organizations/invites`, beta organization API) includes `rbac_group_ids`, an array of strings. For Claude Enterprise organizations it holds the RBAC group IDs recorded on the invite, which are assigned to the user when the invite is accepted. With no groups recorded, its value is `[]`. To put groups on an invite, send them in the request's optional `rbac_group_ids` parameter; a non-empty array there needs a Claude Enterprise organization with RBAC groups and a key with the `write:rbac_groups` scope.